The Zoom plugin is a partner-built Claude plugin in Anthropic's knowledge-work-plugins GitHub repository, made for planning, building and debugging Zoom integrations. One of its skills, `cobrowse-sdk`, includes a features reference for the Zoom Cobrowse SDK. That reference covers four areas: annotations, privacy masking, Bring Your Own PIN (BYOP) and session control. Its overview says the Cobrowse SDK includes features for privacy, collaboration and customization.